A bootcamp graduate on her first job has to outline a program that listens to a Zoom meeting from start to finish. The complete resilient bot in the Zoom plugin's RTMS (Real-Time Media Streams) example, in Anthropic's knowledge-work-plugins repository, gives her five steps. The first, triggering RTMS through the REST API, is optional, since RTMS can also be started manually from the Zoom client. The bot then waits for the `meeting.rtms_started` webhook, through which Zoom sends the WebSocket URLs. It connects with the reconnecting class `ResilientRTMSConnection`, processes each media message, and finally handles graceful shutdown.

```javascript
await triggerRTMSStart(MEETING_ID);
const rtmsInfo = await waitForRTMSWebhook(MEETING_UUID);

const rtms = new ResilientRTMSConnection(rtmsInfo, config);
await rtms.connect();

rtms.mediaWs.on('message', (data) => {
    const frame = parseMediaFrame(data);
    processMediaFrame(frame);
});

process.on('SIGINT', () => {
    console.log('[RTMS] Shutting down...');
    rtms.cleanup();
    process.exit(0);
});
```

The trigger takes `MEETING_ID`, while the webhook wait takes `MEETING_UUID`.